How long does the Anthropic Go SDK wait between attempts when it retries a Claude API request? The pause comes from one of two places. The fallback is a short exponential backoff, in which waits lengthen with successive retries. When the response states a wait time in its `retry-after` header, the SDK honors that duration instead.